**Keeping or reconnecting an MCP server across calls**

Resending an unchanged config leaves a connection intact. Outside a cloud session, a TypeScript Agent SDK app that again names a stdio, HTTP or SSE server it added through a previous call finds its tools still in place and its name absent from both `added` and `removed`. Editing the config triggers a reconnect, reported under `added` and never under `removed`. A server that no earlier call added also lands in `added`, unless Claude Code refuses it, which puts it in `errors`. The method following these rules is `setMcpServers()`.